**Q: We call Claude Sonnet 4.6 through a regional endpoint on Claude Models on Google Cloud (Google managed). What are the options when we move to a newer model?**

Plan on a different endpoint type, because regional endpoints on that platform are offered for Claude Sonnet 4.6 and earlier models. The platform has three types in total:

- **Global:** the baseline price, offered starting with Claude Sonnet 4.5, Haiku 4.5, and Opus 4.5.
- **Multi-region:** dynamic routing within a geographic area, offered starting with the same models.
- **Regional:** for Claude Sonnet 4.6 and earlier.

For a model outside the regional group, choose between global and multi-region. Multi-region carries the same 10 percent premium over global that your Sonnet 4.6 regional endpoint carries now, while global avoids the premium.